Clicking **Resume** on a flagged agent in Claude Managed Agents lets it run, but nothing promises that it will keep running. When risk detection performs its next check, it can put the same agent back into a paused state. This repeat applies under one condition, which is that automatic pause is enabled.